**`CLAUDE.md`, `.claude/rules/` and `cwd` in desktop app worktrees**

`CLAUDE.md` files and the `.claude/rules/` directory load from the worktree in a Claude Code worktree session started from the desktop app. A worktree is a separate working directory with its own files and branch. This differs from project configuration such as settings and hooks, which such a session usually reads from the main checkout's root, where hook commands also run. A hook that needs the files Claude is working on should therefore read the worktree's path from its `cwd` input field.